Model escalation, as described in Anthropic's "How to prepare for AI-driven code modernization projects," means switching to a more expensive model when a less expensive one fails to meet the certificate, the conditions that a change must satisfy to count as correct. The guide attaches a warning: analyze retry rates carefully while piloting on a small part of the codebase, "since several cheap attempts can cost more than one expensive one."